A restaurant group's developer is automating Slack housekeeping for closed locations and needs to know which steps would wipe the Claude Tag conversations that chefs still consult.

Claude Tag session transcripts, which Claude Enterprise organizations read through the Compliance API's remote session endpoints, have no default retention period. Four events delete them:

* removing the channel from Claude Tag (apart from what a channel removal leaves)
* deleting the channel in Slack
* disconnecting the Slack workspace or Enterprise Grid
* uninstalling the Slack app from a workspace

Removing the organization-wide installation from an Enterprise Grid is different and does not delete them. A deleted session's transcript is not recoverable through the Compliance API, so the automation should export the wanted transcripts before it removes a channel or disconnects a workspace.